**Code review debate: my colleague's handler resends immediately whenever Claude in Microsoft Foundry returns a 429. I think that's wrong. Who's right?**

Retrying is correct, but the retries need growing pauses between them. `429 Too Many Requests` means the application has exceeded its rate limit, and the recommended handling is retry logic with exponential backoff: wait before resending, and multiply the wait after each further 429.

Your application has to work out those delays without Anthropic's standard rate limit headers, because Foundry responses omit them, including `anthropic-ratelimit-tokens-reset`. If 429s continue even with backoff in place, consider requesting a rate limit increase through the Azure portal or Azure support.